Group direct messages and one-to-one direct messages fare differently when an organization confines Claude to approved Slack channels. Claude goes off in the group ones, along with channels currently in use, while one-to-one messages fall outside the change. An approved channel shared across an Enterprise Grid might lose Claude as well. These are the side effects of making Claude Tag off by default, a procedure that involves the beta Claude Tag API (Claude Enterprise only). The Claude Tag documentation explains how to limit one-to-one messages or a Grid's shared channels under "Limit Claude Tag to specific channels".